# Design note: RAG for a library of financial reports

## Goal

The application lets users ask Claude questions about a collection of financial reports, some of them around 800 pages long.

## Proposed technique

We propose Retrieval Augmented Generation (RAG), a technique for working with large documents when using Claude. A RAG system does not put a complete report into one prompt. For each question, it locates the most relevant sections and includes only those.

## Why it suits this project

RAG is a good match for large document collections where answers must be precise and contextual, which describes our library of reports.

## Components to build

RAG has three key parts, and the design needs all of them:

- **Preprocessing and chunking.** Each report is split into chunks, meaning smaller pieces of its text. This step has to run before any question can be served.
- **Search.** A mechanism takes a user's question and finds the chunks that are relevant to it.
- **Selection.** The application chooses intelligently which chunks go into the prompt sent to Claude.

## Open question

Text can be chunked in many ways, and we have to decide which approach is best for these reports.

## Cost of the design

Including whole documents in prompts requires neither a splitting step nor a search mechanism, so RAG asks for more engineering up front. Approval should depend on whether its benefits outweigh that additional complexity for our use case. A project with different documents should make the same evaluation for itself.